To give every cloud thread in Claude Code Projects (public beta) the same code, runtime, and reference material, configure them at the project level. Choose the repositories that threads clone and the cloud environment they run in under **Project settings > Environment**; for a repository, asking Claude in the conversation to add it also works. Put files and folders in the project's **Context** tab, and cloud threads can read them under the path `/mnt/project-files`.